**My container only needs to call our backend at api.example.com. Where do I put an allowlist of domains for a Claude API environment?**

Use `allowed_hosts`. It belongs to the `limited` network policy of a `cloud` environment, which you set when calling the beta endpoint `POST /v1/environments`. The value is an array of strings, and it specifies the domains that the container can reach:

```json
{
  "name": "backend-only",
  "config": {
    "type": "cloud",
    "networking": {
      "type": "limited",
      "allowed_hosts": ["api.example.com"]
    }
  }
}
```

Two boolean fields in the same `networking` object, `allow_mcp_servers` and `allow_package_managers`, can open access beyond this list. Both are `false` by default when the environment is created.